**The Vercel variant of the self-hosted sandbox demos**

`managed-agents/self-hosted-sandboxes/vercel/` is a directory in Anthropic's claude-quickstarts GitHub repository. It belongs to a set of demos that run managed-agent sessions on infrastructure the developer controls, where a self-hosted environment is a work queue rather than a sandbox template. The Vercel variant runs those sessions in Vercel Sandboxes, with one Sandbox per session. A webhook from Anthropic starts the process.